An independent researcher finds a flaw in Oluwaseun's calendar MCP server, which Anthropic lists, and can find nowhere to send the details except a social media comment that goes unread for weeks. That gap is something the Anthropic Software Directory Terms require Oluwaseun to close. Under those terms, the submitter agrees to implement and maintain a mechanism for receiving reports of security vulnerabilities. It has to accept reports from two sources, Anthropic and third parties, and the researcher is a third party. Receiving is half of the duty: Oluwaseun must also investigate such reports with a reasonable standard of care. Because the terms say both "implement" and "maintain," a channel that he sets up once and then abandons falls short. He needs a working way for reports to arrive and a habit of looking into them.